**Finding out whom to ask about a project**

A quiet chat project with an unclear name turns up in Kenji's review, and he wants to email whoever set it up. As workspace administrator for a law firm on Claude Enterprise, he has been asking around the office.

The Get Chat Project Usage endpoint of the Claude API answers this, using an API key with the `read:analytics` scope. Each project row has a `created_by` field holding a user object:

```json
"created_by": {
  "id": "id",
  "email_address": "email_address",
  "type": "user"
}
```

`id` is the tagged user identifier (`user_...`), `email_address` is that person's email, and `type` is always `"user"`. Kenji will not always get a person back. `created_by` is null if the project was deleted before attribution was recorded, and it is also null if the creator's account no longer exists.